The `cold-start-interview` skill of the legal-clinic plugin (anthropics/claude-for-legal) includes a table of documents commonly drafted in law school clinics, organized by practice area. Under Family it gives three entries: protective order petition, custody motion and financial disclosure. Under Consumer it gives three more: debt validation letter, FDCPA demand and answer to collection suit. The table sits in the step where the supervising professor names the documents students produce most often, which then become templates for the plugin's `/draft` command.